Obscene content, copyright violations, and hacking tools all fall under one removal category for Model Context Protocol servers: illegal content. A server that contains any of them is subject to removal from the official MCP Registry (in preview) under the MCP Registry Moderation Policy. Illegal content is one of only four grounds for removal there, next to malware, spam, and non-functioning servers, though limited moderation capacity means such a server can remain listed for a time.